Dana owns a small plumbing company and spends her evenings on office work. New inquiries wait for a reply, estimates sit unanswered, customers forget their appointments, and few of them leave a review. She asks whether one tool used with Claude covers all of this.

Zapier for Home Services, a plugin listed in the Claude marketplace, is aimed at that list. Its listing describes it as a way to run the office side of a home service business with Jobber, Housecall Pro and ServiceTitan. It names four jobs: answering new leads, chasing open estimates, texting appointment reminders and getting more Google reviews. These match Dana's four problems one for one. The plugin works through Zapier, and her company keeps its jobs in Jobber, one of the three main systems named. To get it, she opens claude.com/marketplace/plugins/zapier-for-home-services and selects "Add to Claude".